**Q: If I connect UKG Bryte to Claude, I'd only see the same HR data I'm already allowed to see in UKG, right? Not everybody's records?**

Yes, that's correct. UKG Bryte, the Claude marketplace plugin for UKG HR and workforce data, works through the user's own UKG sign-in. What appears in Claude is limited to what that person's UKG permissions allow. Connecting the plugin does not widen anyone's access: if UKG doesn't let a given user view a piece of data, UKG Bryte doesn't show it to that user in Claude either. Two colleagues with different UKG permissions could therefore see different information through the same plugin.